**First day with Claude Desktop at my agency. Do I need to create a Claude account before I can log in?**

No separate Claude account is needed. With Claude for Government, your agency sets up Claude Desktop and you sign in with your work account:

1. Open Claude and select **Sign in with your organization**. Claude displays a pairing code and opens your browser.
2. Enter your work email in the browser, select **Continue**, and sign in the way you normally do at your agency.
3. Read and acknowledge the system-use notification.
4. Compare the pairing code in the browser with the one in Claude, and select **Approve** if they match.

Back in Claude, if it asks you to confirm the account, check that the email address is yours and select **Continue**.